A terminal tool for tabletop game masters, written in Ruby, receives Claude's tavern descriptions bit by bit. Its developer has built a branch that inspects every arriving item and discards whatever isn't prose.

A streaming helper in the Anthropic Ruby SDK replaces that filter. The object returned by `anthropic.messages.stream(...)` has a `text` method, and iterating over it yields only the generated text:

```ruby
anthropic = Anthropic::Client.new
stream = anthropic.messages.stream(
  max_tokens: 1024,
  messages: [{role: :user, content: "Describe a harbor tavern at dusk."}],
  model: Anthropic::Model::CLAUDE_OPUS_5_6
)

stream.text.each { |text| print(text) }
```

Using `print` instead of `puts` joins the pieces without adding line breaks. Streaming with `anthropic.messages.stream(...)` exposes further helpers too, including accumulation and SDK-specific events, should the tool later need more than the words.